The code-based grading example in the Claude Cookbook recipe "Building evals" (March 3, 2024) asks Claude, set to `claude-opus-4-8`, to identify how many legs an animal has. The task is designed so that an exact-match grader written in code can score it. To that end, the prompt closes with this line:

```
How many legs does the animal have? Return just the number of legs as an integer and nothing else.
```

The output can then be compared directly with a golden answer, the reference value, such as "5".